Take the 15 Fable, Opus, Sonnet and Haiku models for which Claude Platform on AWS offers mid-generation guidance from a second model, then add Claude Mythos 5, Claude Mythos 5.1, Claude Mythos 5.2 and Claude Mythos Preview. The result, 19 models, is what the Claude API supports for the advisor, the beta feature in which an executor model consults a higher-intelligence advisor model. A developer who switches from Messages API requests to Managed Agents sessions on the Claude API finds those same 19 models, still under beta status.